Before a call with a prospective partner, startup founder Anika needs to know what kind of deal she has been sent, which jurisdiction governs it, and which terms she should push back on.

The `/review-contract` command in the LegalZoom plugin for Claude works through those questions. It classifies the agreement type and extracts the governing jurisdiction. It also evaluates key provisions, including liability, IP (intellectual property), confidentiality and payment terms, among others. Clauses that need negotiation are flagged, which gives Anika a list of points to raise on the call. When warranted, the command recommends attorney review as well. To run it, she pastes or attaches the contract and types `/review-contract`. According to the plugin's listing, the analysis includes confidence scores and disclaimers that it is not legal advice.